**Can I add the chat, Cowork, and unified monthly active counts together to get a headcount?**

That sum can count the same person more than once. In the Claude Enterprise Analytics API, a user can appear in the chat or Cowork counts and also in the counts for Chat and Cowork unified, the feature that brings Cowork's features into claude.ai chat.

There are several causes. Some activity from unified users, such as voice mode, can still be reported under chat or Cowork. Activity can also split between products on the day a user starts the feature or the day it's turned off for them, and how it splits isn't guaranteed. Weekly and monthly windows include a user in both groups when the window holds both kinds of activity, even on different days. For a headcount, use the overall active user counts.